# How to summarize worktree and plan-mode results in a TypeScript agent

An application built on the Claude Agent SDK for TypeScript can show users a status line whenever the agent enters a git worktree (a separate working directory for the same repository), leaves it, or enters plan mode. Three tools report these events.

**Step 1: entering a worktree.** The `EnterWorktree` tool returns `worktreePath` and `message`, both strings. The branch name, `worktreeBranch`, is optional, so print it only when it exists.

**Step 2: leaving a worktree.** The `ExitWorktree` tool reports the `action` it took, which is either `"keep"` or `"remove"`, together with `originalCwd`, `worktreePath` and `message`. Four fields are optional: the strings `worktreeBranch` and `tmuxSessionName`, and the numbers `discardedFiles` and `discardedCommits`.

```typescript
type ExitWorktreeOutput = {
  action: "keep" | "remove";
  originalCwd: string;
  worktreePath: string;
  worktreeBranch?: string;
  tmuxSessionName?: string;
  discardedFiles?: number;
  discardedCommits?: number;
  message: string;
};

function describeExit(out: ExitWorktreeOutput): string {
  const parts = [`${out.action}: ${out.worktreePath}`];
  if (out.discardedFiles !== undefined) parts.push(`discardedFiles=${out.discardedFiles}`);
  if (out.discardedCommits !== undefined) parts.push(`discardedCommits=${out.discardedCommits}`);
  return parts.join(", ");
}
```

The function compares the two counts with `undefined` so that a reported 0 is still displayed and an absent field is skipped.

**Step 3: entering plan mode.** The `EnterPlanMode` tool has the smallest output of the three. `EnterPlanModeOutput` contains a single string, `message`, which confirms that plan mode was entered. Display that string directly, because the output has no other field to branch on.

All three output types include a required `message`, so one fallback that prints `message` covers any case your interface does not format specially.